Buried in a wine shop's pairing assistant is a homemade rule: let Claude script cellar lookups only when the model ID contains "opus" or "sonnet". The rule shuts out models that can do the job.

Scripted lookups of this kind are programmatic tool calling on the Claude API, meaning that Claude's code calls the shop's tools from a code execution container, with tool version `code_execution_20260120` or later. Beyond Opus and Sonnet models, the feature is supported on:

- Haiku: `claude-haiku-5-5`
- Fable: `claude-fable-5-2`, `claude-fable-5-1`, `claude-fable-5`
- Mythos: `claude-mythos-5-2`, `claude-mythos-5-1`, `claude-mythos-5`, `claude-mythos-preview`

Adding "haiku" to the name match would be a mistake, because Claude Haiku 4.5 does not support the feature. The developer can replace the rule by reading `capabilities.code_execution.supported` for the chosen model from the Models API.